# Launch-day checklist for a workspace with Enterprise Frontier Safeguards on

Use this list when your platform on Claude Platform offers Enterprise Frontier Safeguards (EFS) to its customers and is about to route customer Messages API requests into a workspace with EFS on.

**1. Give a new bucket a minute.** Just after a workspace gets a bucket, Messages API requests can return a 503 error, `storage_not_ready`. Send the request again a minute later. Real traffic waits until you have verified the setup.

**2. Put an approved user profile ID on customer requests.** A user profile represents your customer. A request that lacks an approved user profile ID is one cause of a 400 refusal in a workspace with EFS on.

**3. Keep your own requests out.** A request that your platform makes for itself is another cause of that refusal, so don't send those through this workspace.

**4. Log the approval codes.** A refusal names its reason in `error.details.error_code`, with one of three values:

- `storage_not_approved`
- `human_review_exemption_not_approved`
- `access_transparency_not_approved`

The third value doesn't prove that a request went to the EFS workspace, because your workspace without EFS can also return it. Handle those requests by Anthropic's instructions for customers without EFS.

**5. Hold back customers who are coming from zero data retention (ZDR).** If you removed a customer's ZDR-era mark and then marked them again for EFS, check their status first. Their requests move into a workspace with EFS on only once Anthropic has approved the user profile.